Which of her five tire shops gets the most phone calls from people who found it on Google? Amara, the regional manager, is asked this before a planning meeting. She also wants to know how often people request directions to each shop and how often each one is viewed. A single total for the whole chain would not help her compare them.

Google Business Profile by Markifact is a plugin in the Claude marketplace for managing Google Business Profile reviews, posts and profiles in Claude. According to its marketplace listing, Markifact's Google Business Profile MCP "reports on calls, directions and views per location." Those are the three measures Amara wants, and because the listing says they are reported per location, she can look at each of the five shops separately and compare them.